Developers who prefer to prune conversation history themselves can do so on the Claude Messages API after a summary has been written, but two checks come first. Is an async tool call possibly still running at the summary point? If so, dropping messages is not always safe. Is the summary's `content` `null`? Then no compaction took place and pruning must not happen. Otherwise, the client may discard the compacted messages and transmit everything from the `compaction` block onward, the block that threshold compaction (`compact_20260112`, beta header `compact-2026-01-12`) returns.